**Memory path: structure**

A memory path is the location of a text document (a memory) inside a Claude API memory store, which is a beta feature. It begins with `/` and contains between 1 and 20 segments. An empty segment is not allowed, and neither is a segment equal to `.` or `..`. Letter case matters, since paths are case-sensitive. The value has a minimum length of 2 and matches this pattern:

```
^(/[^/ ]+)+$
```